A freelance developer named Tomasz has written a long chain of if-statements around his Claude calls: if the message mentions a date, do this, then that, then something else. Every new kind of request breaks the chain, and he keeps bolting on branches.

What he needs is an agent. With an agent built on Claude, the developer does not define a rigid sequence of steps. Instead, Claude is given two things: a goal, and a set of tools, which are functions it can call. From these Claude produces a plan for using the tools to achieve the goal, and it decides how to combine them. Tomasz would stop scripting the order of operations, state the objective and supply the tools. This approach suits tasks where the path forward isn't clear, and it carries significant drawbacks in reliability and cost compared with fixed steps.